Thirteen tools are listed for the FullEnrich plugin in the Claude marketplace. Seven of them are the three search tools, the three list tools and the balance check `get_credits`. The other six deal with enriching contacts and exporting results:

- `export_companies`
- `export_contacts`
- `export_enrichment_results`
- `enrich_bulk`
- `enrich_search_contact`
- `get_enrichment_results`

FullEnrich uses enrichment to add work emails and phone numbers to selected B2B contacts.